**Questions and answers before a move to Claude Opus 5.6**

*We use Claude Sonnet today. Will prices change?*
Yes, upward. Claude Opus 5.6 charges more for input and for output than Claude Sonnet 5.6, Claude Sonnet 5.5 or Claude Sonnet 5.

*Can Claude tell us what would fail without modifying the project?*
It can, through the `/claude-api` command:

```text
/claude-api list what breaks moving to claude-opus-5-6. Don't edit code.
```

*And can it do the migration?*
The same command takes a request to migrate an existing project:

```text
/claude-api migrate this project to claude-opus-5-6
```

*Our installed SDK has no constant for Claude Opus 5.6. Where does it come from?*
The constant arrives with the latest version of your SDK, so update to it.

*Does updating the SDK create other work?*
It does when the latest version is a new major version for you. In that case, migrate to API version `2026-10-21` as well.

*We are on Claude Sonnet 5. Which controls go away?*
Among other changes, Claude Opus 5.6 gives you no way to switch thinking off and no way to force a tool call. Its default effort level also sits below that of Claude Sonnet 5. To get a tool call, ask for it in the prompt, and to get less thinking, lower the effort level.